Before each club meeting, amateur runner Ibrahim exports his pace figures to a laptop just to draw a graph. Lists of numbers tell him little until he sees their shape.

Claude for Android draws health insights as native Android charts directly in the conversation, using data from Health Connect, Android's central platform for health and fitness data. Line charts track trends over time, such as pace, heart rate, or weight. Bar charts compare activity across days or weeks, and progress indicators show goals and milestones. Ibrahim might ask, "Show me how my daily step count compares week over week." Tapping a chart element brings up more details about that data point.

He needs a Pro, Max, or Ultra plan, Android 14 or later, and to be a US user, because the health features are in beta under those conditions. Claude provides no medical guidance.